A developer is estimating costs for a travel-budget planner. In some requests Claude looks up current fares online and then runs a script to total the trip. In others it only runs the math on figures the traveler typed in. Her spreadsheet charges a script-running fee on every request.

The spreadsheet overcounts. On the Claude API, code execution is free when the request includes web search or web fetch in the versions `web_search_20260209`, `web_fetch_20260209`, or later. Such a request pays standard token costs but no additional charge for code execution. The waiver covers any code Claude runs directly. It also covers the code behind dynamic filtering, where Claude filters web results before they reach its context window.

Her math-only requests include neither web tool, so standard code execution pricing applies to them. The spreadsheet needs a separate row for each request type.